**Five mistaken beliefs about class-based tools in the Anthropic Java SDK**

Class-based tools are Java classes handed to `addTool()` on the builder of the beta `MessageCreateParams`. The SDK derives a tool name and a JSON schema from each one.

**"If `addTool()` throws, the API has refused my schema."** The `IllegalArgumentException` is raised by a check inside the SDK that runs by default. It disallows things such as a `Map` field, `minimum`, `pattern` and `default`. Its rules are near the API's supported JSON Schema subset but differ from it.

**"The local check is all or nothing."** It is switched off per tool, with a second argument, after which the API does the checking for that tool:

```java
import com.anthropic.core.JsonSchemaLocalValidation;

MessageCreateParams.builder()
    .model(Model.CLAUDE_OPUS_5_6)
    .maxTokens(2048)
    .addTool(GetWeather.class, JsonSchemaLocalValidation.NO)
    .addUserMessage("What's the temperature in New York?");
```

Other tools added without the argument keep the default check.

**"Every capital letter starts a new snake-case word."** A capital that comes right after a digit receives no underscore. A class called `S3Upload` is exposed to Claude as `s3upload`.

**"Only the tool calls need to be sent back."** When the conversation continues after a tool call, `.addMessage(response)` on the builder adds Claude's complete `BetaMessage` as it arrived. Thinking blocks, if the reply has any, go back with it.

**"Tool use always means writing a loop."** A hand-written loop suits code that needs custom control over how tools execute. Other applications can use the SDK's tool runner, which takes on both jobs: running the tools and sending their results.